`crypto-analyst` is one of the components of the Blockworks plugin for Claude. The plugin's listing calls it a "Crypto research analyst", and it answers multi-part questions about assets, protocols and markets. Its answers draw on two kinds of Blockworks material, documents and datasets. Comparisons and deep dives are among the uses that its description names for it.